The Common Room watchlist skill suggests a group action when several contacts show the same signal: enroll them or push them to a call list. It does not carry out those actions itself. Sequences, call lists and CRM exports all go through contact-actions, a separate skill in the same partner-built Common Room plugin for Claude.